"The memo says FYI next to my feature, so I can ship, right?" a product manager asks Dana, the company's product counsel. Dana has so far read only the flagged entries herself.

The memo comes from Launch Radar, the Claude Managed Agent template in anthropics/claude-for-legal that scans a launch tracker for upcoming legal work. Its README warns that the triage is a routing decision, not a legal review. "Needs review" means that a product counsel should look. "FYI" does not mean the launch is fine, and "skip" does not clear the launch. So the label gives the product manager no approval.

The README has advice for Dana as well: review the full radar, not only the flagged items, because "the un-flagged items are where you lose the ones you needed to see."